`computer_toolset_20260801` replaces earlier computer use tool versions in Messages API requests to Claude Opus 5.6 (`claude-opus-5-6`). A request that declares one of those older versions can be refused with a 400 error. For code coming from Claude Opus 5, 4.8, 4.7, 4.6, 4.5 or 4.1, or from Claude Sonnet 5, swapping the declaration is only part of the work, because the toolset also changes the agent loop.